A product lead at a small writing-app startup is choosing among AI vendors and asks how a larger company decided, especially where the sound of the text matters. Notion's evaluation, reported in Anthropic's case study, offers one account. Notion wanted quality that matched its product's standards, so co-founder Simon Last's team tested multiple providers. The team found Claude Opus consistently ahead on the criteria that mattered most to it: reasoning, instruction-following and tone. Last said Claude powers many use cases where Notion cares about "the response's feel and vibe." As Notion looked to expand to one-click skills, he said, certain tasks like writing and editing were better served by Anthropic's models. His conclusion was: "Ultimately, we found Claude to be the best across the board." These are Notion's findings on Notion's own criteria.